A teacher who codes on weekends maintains a quiz-making Model Context Protocol (MCP) server that asks the client's model for answers. He has been pasting instructions such as "be brief" into the question itself, and wants proper fields for the role, the length limit and the temperature.

An MCP Sampling request, method `sampling/createMessage`, has them. Its `params` can include `messages` (each with a `role` and `content`), `modelPreferences`, `temperature`, `systemPrompt` and `maxTokens`:

```json
{
  "method": "sampling/createMessage",
  "params": {
    "messages": [
      {
        "role": "user",
        "content": {
          "type": "text",
          "text": "What is the capital of France?"
        }
      }
    ],
    "temperature": 0.1,
    "systemPrompt": "You are a helpful assistant.",
    "maxTokens": 100
  }
}
```

In protocol version `2026-07-28` this request is delivered inside `InputRequiredResult.inputRequests`. That version also deprecates Sampling, so his server SHOULD migrate to a direct LLM provider integration.